When a service's throughput graph drops to zero, the service may still be running and only its reporting may have failed. An independently collected measurement settles the question: host-level CPU, the intake of a consumer downstream, or the request count at the load balancer. A steady, normal reading there points to the collection pipeline, such as a silent agent or exporter, as the suspect instead of the service. This test comes from the "Is it real?" checklist of the `incident-investigate` skill in Anthropic's claude-tag-oncall plugin, under the heading "Data gap vs real drop".